An application running on a Claude Opus model may need answers that match a JSON schema it provides, such as an API response body. That is available with `claude-opus-4-5-20251101`, `claude-opus-4-6`, `claude-opus-4-7`, `claude-opus-4-8`, `claude-opus-5`, `claude-opus-5-5` and `claude-opus-5-6`. All of them are supported models for the feature that holds responses to a schema, called structured outputs.